Five controls govern the work Claude does at an investment firm, covering access, calculation, production systems, approval and records. In order, their titles are "Access follows existing permissions," "Exact calculations run as code," "Agents stay out of production paths," "A person signs off" and "Everything is recorded." The list comes from "The AI investment firm," a guide that Anthropic published.